**How do I know when to stop looping over Workspace members in the Claude API?**

Check `has_more`. It is a boolean in the response of List Workspace Members (`GET /v1/organizations/workspaces/{workspace_id}/members`, in the Claude API's beta organization endpoints), and it tells you whether further results exist in the direction you requested. That direction matters. If you are moving forward with the `after_id` cursor, `true` means more members come after the current page; if you are moving backward with `before_id`, it refers to results before the page. A forward loop keeps requesting with `after_id` set to the response's `last_id` while `has_more` is `true`, and ends once it is `false`.